Claude Managed Agents webhooks are notifications that Anthropic delivers to a developer's HTTPS endpoint when a major state change occurs, such as a session going idle or terminating. The feature is in beta on every model. Its status is the same whichever supported model an agent runs, so `claude-opus-5-6`, `claude-sonnet-4-6` and `claude-haiku-4-5-20251001` all have webhooks at the same beta level. Among the models that Managed Agents supports, none has webhooks in a status other than beta.